The **I've granted access** click marks the end of the cloud-side work when you link an account in Anthropic's Verification Portal. Make it once the verification setup in AWS, Google Cloud, or Azure has finished. Starting with that click, the portal saves your linking attempt. The saved attempt exists only in the browser where you clicked.